# Decision guide: how open should Claude Tag be in your Slack workspace?

Under the earlier Claude in Slack, each user set the app up individually by linking a claude.ai account. Claude Tag, its replacement, drops that per-user setup in favor of setup on the admin side. Two questions that shape its reach therefore go to the admin: who can give Claude work, and where Claude operates.

**Question 1: who can hand Claude work in channels?**

After the switch, the default is open. A Slack user who has never linked a claude.ai account can assign work to `@Claude` in a channel. The admin's access restriction setting determines what happens from there.

- Leave it open if you want people without linked accounts to keep using Claude in channels as the default allows.
- Narrow it if only members of your organization should be able to hand Claude work.

**Question 2: in which channels does Claude operate?**

An admin can restrict where Claude Tag operates by limiting Claude to specific channels.

- Limit it to chosen channels when you want a small footprint, a pilot being the typical case.
- Skip the limit when you have no reason to confine Claude to particular channels.

**Telling the two apart.** A concern about people points to the access restriction setting, while a concern about places points to the channel limit.

**What about accounts that were already linked?** Users keep those connections. They power one-to-one direct messages, which still run on each user's own claude.ai account; the shared identity applies to channels.